**`AADSTS50011` and `AADSTS900971` in Claude Desktop on 3P**

`AADSTS50011` or `AADSTS900971` during a Microsoft Entra sign-in through the OS identity broker in Claude Desktop on 3P points to the platform's broker redirect URI. Either it is missing from the Entra app registration, or it doesn't exactly match the required value. Add or correct it under **Authentication → Mobile and desktop applications**.